An automation specialist at a publishing house is writing a tool that edits the service logins stored for Claude Tag. One entry is marked differently from the rest, and she wants to know where that one is meant to be edited.

The marker is the `read_only` field on a Claude Tag Bundle credential, which is a credential that a Bundle holds for the sessions that use it. A credential whose `read_only` is true is changed in claude.ai. The API call for changing credentials is Update Bundle Credential:

```
POST /v1/organizations/claude_tag/bundles/{bundle_id}/credentials/{credential_id}
```

For the entry with `read_only` set to true, she goes to claude.ai and makes the change there. She also has her tool check `read_only` before each edit, and when the value is true it directs the person to claude.ai.